**`invalid_grant`, `invalid_scope`, and `unauthorized_client`: effect on the authorization code**

`invalid_grant`, `invalid_scope`, and `unauthorized_client` differ in what they can do to an authorization code at the Claude Platform OAuth (beta) token endpoint.

| Error | Cause | Effect |
| --- | --- | --- |
| `invalid_grant` | `redirect_uri` or `code_verifier` doesn't match the code | The code is used up |
| `invalid_scope` | `billing:attribution` was removed from your app | A code exchange uses up the code |
| `unauthorized_client` | Your app isn't set up for the request | No code is used up and no refresh token is revoked |